# The usage-credits row in Claude Code: a comparison by plan

While usage credits are turned on, the `/usage` command in Claude Code includes a usage-credits row for the current month. What the row contains depends on the plan and on whether a spend limit exists.

| Situation | Pro, Max, Ultra | Team, Enterprise |
| :- | :- | :- |
| A limit applies to you | Spend against the monthly spend limit you set | Your own spend against the limit your organization set for you |
| No such limit | `Unlimited`, with no spend figure | Your spend, with no limit beside it |

The no-limit case is where the plans diverge most. A Pro, Max, or Ultra subscriber who hasn't set a monthly limit sees no amount in the row. A Team or Enterprise member without a limit of their own still sees what they have spent.

Two further rules hold on Team and Enterprise. A limit that covers the whole organization never appears in the row, so an absent limit there says nothing about whether an organization-wide limit exists. And while usage credits are off for you, `/usage` shows no usage-credits row.

When you do have a spend limit, the row appears as soon as usage credits are on, reading 0% until you first spend usage credits. Claude Code behaved differently before v2.1.236: the row was shown only on Pro, Max, and Ultra plans, and a row with a spend limit stayed hidden until something had been spent.